Someone opening a company research report needs to see which company it covers and when it was written, and someone checking it needs to trace where its information came from. Anthropic's financial-services repository on GitHub handles both in one template. The top carries the title "COMPANY RESEARCH REPORT: [Company Name]", a date, an optional analyst name and a table of contents. The bottom reads:

```
DATA SOURCES
[List all sources with dates and URLs]
```

This is the output format for Task 1, Company Research, in the equity-research plugin's initiating-coverage skill.